**Q: Who in our company is allowed to hook up a custom gateway for Claude Tag, and do we have to open a ticket with Anthropic to get it done?**

You do it yourselves. According to the README of the `anthropics/claude-tag-wif-gateway-sample` repository, gateways are connected in Claude Tag admin settings with no Anthropic involvement. Two kinds of people can make the connection: an organization Owner, or an admin who has full Claude Tag management permission. The gateway connection belongs to Claude Tag's Federated cloud access feature, which the same README describes as being in public beta.